If Claude's access in one Slack channel differs from what the attachments suggest, check whether that channel has been opened to a second workspace. Such sharing alters which Claude Tag Bundles are in effect there, a Bundle being a named set of access attached to a channel or workspace. Pipelines that grant tools with the beta Claude Tag API (Claude Enterprise only) should therefore plan separately for shared channels.